The Claude Tag API, a beta for Claude Enterprise organizations only, usually refuses a request to remove a Slack channel in which Claude is on. Claude being on purely by inheritance, for instance from the workspace's value, counts too. For that reason, the first of the two Terraform applies in a removal sets `enabled = false` in the channel resource's `settings`, alongside `deletion_protection = false` on the resource. One exception exists: with a restricted compliance configuration, removal works while Claude is on, and `enabled` shouldn't be changed.